**Correctly written hostnames that are still turned down**

Every entry in a film review summarizer's site list is a tidy hostname, with no scheme, port or duplicate. Even so, one entry blocks agent creation, and another blocks session creation later.

Claude Managed Agents (beta header `managed-agents-2026-04-01`) applies two checks to a web tool's `allowed_domains` beyond format. First, the API rejects a domain that Anthropic's crawler is not allowed to access. This happens on agent create and update, and on session create and update when `tools` is supplied.

Second, in a cloud environment with `limited` networking, session create and update compare `allowed_domains` with the environment's `allowed_hosts`. An entry on an enabled web tool that is not within `allowed_hosts` causes a 400 error. For example, `docs.example.com` is not within `["example.com"]` but is within `["docs.example.com"]` or `["*.example.com"]`. Adding the host to `allowed_hosts`, or removing the entry from `allowed_domains`, fixes it.